**Q: I've got a compliance API key from Anthropic and I'm scripting a pull of the activity feed. Where in the request does the key go?**

Anthropic's example request to `GET /v1/compliance/activities` sends the compliance API key as a bearer token in the `Authorization` header. The key is read from an environment variable named `ANTHROPIC_COMPLIANCE_API_KEY`:

```bash
curl https://api.anthropic.com/v1/compliance/activities \
    -H 'anthropic-version: 2026-10-21' \
    -H "Authorization: Bearer $ANTHROPIC_COMPLIANCE_API_KEY"
```

The header value is the word `Bearer`, a space, and then the key. The double quotes around that header let the shell substitute the variable's value. The same Compliance API request also carries the `anthropic-version: 2026-10-21` header.